Long-running sessions don't receive skill updates pushed to GitHub after they began. Imagine a teammate commits a new `code-review` skill to the root `.claude/skills` directory an hour into a Claude Managed Agents (beta) session that mounts the repository. That commit isn't picked up by the running session, and the fix is to start another one. The cause is the repository skill scan, which happens once, at session start.